**Typed the command for an MCP skill in Claude Code, got `Unknown command`. A teammate sees a message about not being able to read organization limits. Same problem?**

These are two separate cases among the troubleshooting steps for skills from MCP (Model Context Protocol) servers, and the fixes differ.

For `Unknown command`, send the command a second time. Do the same if Claude handles your command as ordinary text and doesn't run it.

Your teammate's prompt probably reads `Claude Code could not read whether your organization limits this connector`. The remedy for that message is restarting Claude Code. If skills are still missing afterward, review the supported setups, the approval, and the `claude --debug=mcp` log.